Having built an approval pop-up for his open-source editor plugin's one-step tool installer, Lukas asks whether he can call the security work finished. The plugin acts as a Model Context Protocol (MCP) client, so SEP-1024, a Final proposal created 2025-07-22, is the relevant design. It makes the consent dialog mandatory for one-click local MCP server installation and recommends sandboxing and signatures as additional security layers on top of it. Consent alone leaves gaps: a user may approve a malicious command despite the warning, and an attacker may disguise a command so that it appears legitimate. Lukas should keep the dialog, which is a MUST-level requirement, and consider sandboxing and signatures as the recommended additions. SEP-1024 lists its reference implementation as N/A and is kept as a historical record, so the current MCP specification governs.